Copying a working line and changing the verb seemed safe to a developer at a kayak-rental outfit. Attaching and listing river maps for the Claude agent both began with the session's ID, so the new detach call was written the same way.

The resource methods for Claude Managed Agents (beta) in the Anthropic Java SDK do not share a first argument. A resource is a file or repository attached to a session. `add` and `list` start with the session ID. `delete` starts with the resource ID, and the session ID moves into `ResourceDeleteParams`.

```java
var resource = client.beta().sessions().resources().add(session.id(), ResourceAddParams.builder()
    .betaManagedAgentsFileResourceParams(BetaManagedAgentsFileResourceParams.builder()
        .fileId(file.id())
        .build())
    .build());

var listed = client.beta().sessions().resources().list(session.id());

client.beta().sessions().resources().delete(resource.id(), ResourceDeleteParams.builder()
    .sessionId(session.id())
    .build());
```

The fix for the rental app is to put `resource.id()`, a value such as `"sesrsc_01ABC..."`, first and to supply `session.id()` through `.sessionId(...)`.